Recording of a `compliance_api_accessed` activity for the Compliance API's Security posture endpoint depends on four conditions about the request:

* It passes the key check.
* It passes the scope check.
* It passes the version check.
* It has no query parameter.

A successful outcome is not on the list, so the activity is recorded whether the request succeeds or fails. The rule applies to requests made with a key for the parent organization or a key for a single organization on Claude Enterprise.